A math tutoring app gives Claude Haiku 4.5 a fixed allowance of 8,000 tokens to reason before answering, and it shows students the first piece of each response. The developer points it at Claude Haiku 5.5 and every call returns a 400 error.

The cause is the `thinking` parameter of the Messages API. On Claude Haiku 5.5, the value `{"type": "enabled", "budget_tokens": N}` returns a 400 error. It has to become `{"type": "adaptive"}`, which selects adaptive thinking:

```json
{
  "model": "claude-haiku-5-5",
  "max_tokens": 16000,
  "thinking": { "type": "adaptive" },
  "messages": [{ "role": "user", "content": "Factor x^2 + 5x + 6." }]
}
```

The display code needs a change as well. A response arrives as content blocks, each with a `type`. Code migrating to Claude Haiku 5.5 should pick out the answer by checking each block's `type` instead of treating the first block as the answer.